**Access request review: a cost analyst on Claude Platform on AWS**

*Request.* An analyst wants to see what the organization spends on Claude Platform on AWS. The ticket proposes `AnthropicFullAccess`, or `AnthropicReadOnlyAccess` as a fallback.

*First option.* `AnthropicFullAccess` grants `aws-external-anthropic:*`, which includes write actions that reading spend does not involve.

*Second option.* `AnthropicReadOnlyAccess` consists of `Get*`, `List*` and `CallWithBearerToken`, the action for API key authentication. It does reach usage and cost data, and it reaches much more. The two wildcards, which also appear in `AnthropicInferenceAccess` and `AnthropicLimitedAccess`, make every API resource readable apart from those under Safety Cases.

| Readable through `Get*` and `List*` | Limit |
| --- | --- |
| File contents, skill contents, batch results, session conversation history, memory store contents | None; every workspace is included |
| Agents and environments | None |
| Vaults and webhooks | Credential secrets and signing secrets stay hidden |
| User profiles | None; every profile in the account is included |
| Encryption keys | Registered ARNs and metadata only, never key material |
| Activity Feed | Only if the Compliance API is on |
| Telemetry destinations | Header values stay hidden |
| Usage and cost data | None |

*Decision.* The analyst would gain session transcripts and file bytes along with the spending figures. Limiting what a principal can read means replacing the managed policy with a custom one that names only the required actions. The reviewer therefore asks for a custom policy built around `ListAccountUsage`, which authorizes `GET /v1/organizations/analytics/usage`, and `ListAccountCost`, which authorizes `GET /v1/organizations/analytics/cost`.